The Beautiful.ai MCP connector, listed in the Claude marketplace, is not limited to producing a first draft. It can continue working on a deck it generated or on any deck the user already has. The edits it supports include rewriting slides, adding slides, redesigning slides and restructuring the deck. It can also add images, drawn from stock photos, web search or the user's Team Assets.